**How a text message looks when listing a Bedrock thread's events**

The text "Summarize claim 2291." shows up inside a `content` array in Anthropic's example 200 response for listing Claude Managed Agents thread events on Amazon Bedrock, as this block:

```json
{"text": "Summarize claim 2291.", "type": "text"}
```

Alongside it, the event from the beta List Session Thread Events endpoint carries an `id` prefixed with `sevt_`, a `sent_by` object describing the sender, and the `processed_at` timestamp `2026-03-15T10:00:00Z`. Its `type` field names it a `user.message` event.